**`javascript_exec` and the page's authority**

`javascript_exec` is a member, meaning one of the callable tools, of the beta browser toolset in the Claude Python and TypeScript SDKs. It runs with the authority of the page itself, which covers the page's cookies, its storage, and its signed-in sessions. For that reason the browser profile must not be signed in to any account whose data or actions you wouldn't hand to Claude. The member is off by default.